**Blocked domains in Claude Tag bundles**

A blocked domain is a bundle entry that can refuse a request to a host that is otherwise allowed, for commands that Claude Tag runs in the sandbox. To deal with one, check the bundles that apply to the Slack channel. On a bundle's page, look under **What's in it** for the entry with the **Blocked** badge, then select **Edit** or **Remove** from that entry's menu. Retry the request in a new thread to confirm the change.